Permanent loss is the risk when writes keep failing in the Enterprise Frontier Safeguards beta: by about 72 hours after the request, Anthropic has stopped retrying, and the data it then deletes is beyond anyone's recovery. Don't treat 72 hours as your target. The bucket needs to work again within about 46 hours of the request, and every workspace has to remain on that same bucket. These figures apply to Sealed Safety Data, the prompts, responses, and model reasoning encrypted in Anthropic's format, when the bucket is on Google Cloud Storage.